A backend developer's agent calls several outside web services while it works. He wants to see those outgoing calls, send some of them to a different destination, and let the agent reach one internal service as well.

Cloudflare is one of the supported providers for self-hosted sandboxes in Claude Managed Agents, announced by Anthropic in public beta on May 19, 2026. A self-hosted sandbox is where the agent executes its tools. Cloudflare runs sandboxes at scale using microVMs and lighter-weight isolates, and it puts outbound network requests in the customer's control in three ways. It offers zero-trust secrets injection. It offers customizable proxies that audit, reroute or modify egress, meaning outbound traffic. It can also connect to internal services over Cloudflare's network. The proxies address his wish to inspect and redirect calls, and the network connection covers the internal service.